**Q: My OTLP receiver can't handle gzip. Will the Claude API's span deliveries just fail?**

Not if the receiver rejects them with the right status. The Claude API gzips the requests that deliver OpenTelemetry spans to your destination endpoint and marks them with `Content-Encoding: gzip`. When the endpoint replies to a compressed request with `400`, `406`, `415` or `422`, the API immediately resends those same spans uncompressed.

After that fallback, later requests to that destination usually go out without compression for about a day. The resend shares the delivery's time budget: a delivery times out after 10 seconds in total, resend included.